**Making an administrator's MCP file take full effect**

Restarting open Claude Code sessions is the step that gives a newly added managed MCP file its complete effect. As of version 2.1.326, released on November 16, 2026, a session that was already running could pick the file up at its next check, but only a restart applied all of it. The file in question, added mid-session by an administrator, is `managed-mcp.json`.